**Who controls MCP Prompts, Resources and Tools?**

*I know the three MCP building blocks, but I mix up who is in charge of each. Does the model decide on all of them?*

No, the Model Context Protocol (MCP) gives each component a different controller. Prompts, which are templates, are user-controlled. Resources, which give access to data, are application-controlled. Tools, which take actions, are model-controlled.

Only Tools belong to the model. You can see this in Claude Code, which has an MCP client built in: with a server connected that offers a `document_path_to_markdown` tool, a request to convert a `.docx` file to markdown leads to that tool being used automatically. Prompts stay with the user, and Resources stay with the application.